Some failures stay in place however the prompt is rewritten: in measured tuning work for Claude-powered apps, one newer model had a failure mode that was not prompt-addressable at all. Where prompt edits did help, by +30 points on one model family and +15 points on another, the improvement did not carry over beyond the model it was earned on. Such gains are described as model-specific, and they are why a cost-reduction search freezes the model before tuning the prompt.